An analyst at a logistics company uses Claude on a Team plan. At home, on his personal Free account, he linked his Google files to Claude in a minute. At work the option isn't in his list at all, and he wonders whether his employer bought the wrong plan.

The plan is fine. The Google Drive connector, which lets Claude search, read, and create files in Drive, is available on every Claude plan: Free, Pro, Max, Ultra, Team, and Enterprise. Team and Enterprise plans add one step, because Google Drive doesn't appear in a member's connector list until an Owner adds it for the organization.

He should ask an Owner to add Google Drive. That action doesn't sign anyone in. Afterward each member, the analyst included, connects their own Google account.